**Auto mode and WebFetch prompts in Claude Code**

Auto mode is the permission mode in which Claude Code terminal and VS Code sessions start by default. In auto mode, WebFetch, the tool that looks things up on web pages, runs without prompting you first. The exception is a domain matched by an `ask` rule, which still brings a prompt. In place of your approval, the classifier reviews each fetch and is able to block it. Manual mode and `acceptEdits` mode work differently: Claude Code requests your permission for the fetch.